`go install 'github.com/anthropics/anthropic-cli/cmd/ant@latest'` still works, but it delivers the newest v1 release of `ant`, Anthropic's CLI for the Claude API, and prints no error or warning about it. Version 2.0.0, the first to use API version `2026-10-21`, lives under a path that includes `/v2`:

```bash
go install 'github.com/anthropics/anthropic-cli/v2/cmd/ant@latest'
```

Only Go installs need this edit. The Homebrew command is the same as before, and so are the release downloads.